To automate structure checks on a Claude Code slash command file, a script can reject a missing file, a name without `.md`, and an empty file, each with exit status 1:

```bash
if [ ! -s "$COMMAND_FILE" ]; then
  echo "ERROR: File is empty"
  exit 1
fi
```

YAML frontmatter is examined only if line one begins with `---`. In that case any marker count other than 2 within the first 50 lines is also an error. This is the behavior of validate-command.sh, the example given in testing-strategies.md in the command-development skill of Anthropic's plugin-dev plugin.